A sales operations analyst has a spreadsheet export of hundreds of people invited to a customer summit. They must be loaded into the event, and the senior leaders of one company need special marking and the best seats.

The RSVPify connector for Claude lists guest list management among its uses. RSVPify is an event operations platform, and its Claude marketplace listing shows the job as one prompt: "Import the attached CSV of 972 guests into the Leadership Summit event. Tag anyone from Acme's exec team as VIP and seat them at the head table."

Three steps are packed in there: importing guests from an attached CSV file into a named event, applying a VIP tag to one company's executive team, and seating those people at the head table. The analyst attaches his own CSV and names his event and company in the same way.